**Is there a signal that an agent's output files are ready?**

*I'm fairly new to self-hosted Claude Managed Agents. My agent writes reports to `/mnt/session/outputs`, and I'd rather not guess when the server has picked them up. Does it tell me?*

It does, through the `session.files_synced` event. The server emits it once it has finished copying the outputs of a turn.

Two conditions apply. First, file events like this one need `self-hosted-files-2026-12-09` in the `anthropic-beta` header. Second, they are in preview and subject to change, so allow for adjusting code that depends on them. Note also that a turn that changed no outputs produces no such event, which means any wait needs a time limit.